A large tool catalog did not have to raise cost in Anthropic's triage test on Claude Sonnet 5 with prompt caching enabled. Across totals of 7 to 502 tools, one configuration stayed between $0.55 and $0.56 a run, which beat loading everything by 45% at the largest size. Correct answers fell in the same range in both configurations, 15 to 18 out of 20 issues, and the agent called only its own two tools. The flat-cost configuration placed the extra tools behind tool search by marking them `defer_loading`.